The contents of a company's database are specific to that company's system, and today's weather or a current price falls outside what Claude saw in training. Claude cannot supply such values from text alone, so they have to be fetched. On the Claude API, the fetching is done with tool use: Claude asks for an operation, the application's code or Anthropic's servers run it, and the fresh or external data is returned for Claude to use.